**Can a custom eval chart pull in a charting library from a CDN?**

No. A user might ask for a chart that `report.html` does not show, and a CDN-hosted script or web font would be a quick way to build it, but extra eval and hillclimb pages in the `claude-api` skill fetch nothing over the network, images included. Their `Content-Security-Policy` meta tag extends that limit to anything embedded in them. Built this way, the eval data never leaves the machine, and the finished page is opened directly through `file://`.